**Q: Since a September 2026 Windows update, Cowork on my PC can't get to my files. Should I reinstall Claude?**

No. The cause was a change in Windows, so restarting or reinstalling Claude did not help. A Windows update released September 8, 2026 (including KB5124008) stopped Cowork from reaching files when it ran on a Windows PC, and tasks failed or the workspace did not start. Microsoft resolved this on September 14, 2026: install the latest Windows update and restart your PC.

The problem affected Cowork sessions running on the computer, Cowork on third-party inference deployments, and Chat sessions on those deployments when using advanced file analysis. Cloud sessions, including Chat cloud sessions, and Claude Code, including the Code tab, were not affected.